Only the host can silence other people in a Zoom meeting embedded with Component View (`ZoomMtgEmbedded`). A host mutes all participants with `client.muteAllAudio(true)` or targets one person by ID with `client.muteAudio(userId, true)`. Muting oneself is a separate method that the Zoom plugin's skill in anthropics/knowledge-work-plugins does not mark as host only: `client.mute`, which takes `true` to mute and `false` to unmute.

```javascript
// Mute all (host only)
await client.muteAllAudio(true);

// Unmute self
await client.mute(false);
```